**Once the research phase ends, we drop the search tool from the request to keep the list short. Harmless, right?**

It costs you the reasoning so far. Models that run the preserved-thinking prefix check on the Claude API, Claude Fable 5.1 among them, compare the tools in the current request with those in place when each `thinking` block was produced. Removing a plain tool mid-conversation invalidates the blocks from before the removal, and adding one does the same. The break is reported with the pattern `tool_set_changed`. In your case, the thinking from the whole research phase would be affected. Keep the tool list as it started, and withdraw the search tool by reference instead of deleting its definition.